When scheduling the replacement of a certificate authority (CA) that you supplied, along with its key, to a Claude Enterprise MCP tunnel, count back 90 days from the CA's expiry date and finish earlier than that. The margin comes from the length of each server certificate, which is 90 days. A CA that would expire before such a certificate does is rejected by the tunnel's setup component, the part of the deployment that issues server certificates.